**Questions and answers about /beacon-integrate**

*Where does the `/beacon-integrate` command come from?*
It is part of Riskified Beacon Integration, a plugin in the Claude marketplace on claude.com.

*Which product is the plugin for?*
The plugin is for Claude Code. Its listing describes the contents as "Riskified developer tools for Claude Code".

*What job does the plugin do?*
According to its marketplace listing, Riskified Beacon Integration automates the work of integrating Riskified's beacon fraud detection into merchant storefronts. A developer whose task is to put that beacon fraud detection into a merchant's storefront is facing the job that the listing describes.

*How many commands does the plugin include?*
Riskified Beacon Integration includes one command. The "What's included" part of the listing has a single entry, `/beacon-integrate`, and marks that entry as a command.

*Whose description of the plugin is this?*
The statement that the plugin automates beacon fraud-detection integration is the claim of the plugin's own marketplace listing.

*How does someone find the plugin?*
Its page is at https://claude.com/marketplace/plugins/riskified-beacon-integration. That page shows the plugin's name, the one-line description, the included command and an "Add to Claude" link that opens in a new tab.